A game studio built a tool that drafts dialogue for side characters, then shelved it between projects. When a writer opens it again, nothing generates. The tools programmer wraps the Claude API call in a retry loop, but requests to `claude-3-7-sonnet-20250219` keep failing.

Retrying can't fix this, because Claude Sonnet 3.7 has been retired. Its deprecation was announced on October 28, 2025, and it was retired on February 19, 2026. For a retired model, the Messages API on the Claude API responds with a 404 `not_found_error`.

Anthropic recommends `claude-sonnet-5-5` in place of Claude Sonnet 3.7. The programmer removes the workaround, sets the model to `claude-sonnet-5-5`, and has the writer review a batch of dialogue from the new model to judge how it suits the game.